**Parsers, string comparisons, and watermarked output**

*Our pipeline parses Claude API responses strictly and chokes on stray bytes. Before I schedule work: does the watermark leave a signature or zero-width junk that my parser has to tolerate?*

There is no work to schedule for this. Anthropic's text watermark, which text from supported Claude models carries, adds no hidden characters to the output and no extra tokens either. Your parser won't meet an invisible marker or an appended signature that came from the watermark, so there is nothing for a cleanup step to find.

Response handling can stay exactly as it is: the code that reads, parses, and stores Claude's responses needs no watermark-related changes.